**Test plan: what a smoke test of batch submission can and cannot prove**

*Scope.* The test covers a Python SDK helper that submits work to the Message Batches API, which runs Claude Messages requests asynchronously.

*Test input.* One small request to Claude Opus 5.6 is enough. The two imports supply the wrapper types: `Request` for the batch entry and `MessageCreateParamsNonStreaming` for its Messages parameters.

```python
import anthropic
from anthropic.types.message_create_params import MessageCreateParamsNonStreaming
from anthropic.types.messages.batch_create_params import Request

client = anthropic.Anthropic()

message_batch = client.messages.batches.create(
    requests=[
        Request(
            custom_id="my-second-request",
            params=MessageCreateParamsNonStreaming(
                model="claude-opus-5-6",
                max_tokens=1024,
                messages=[{"role": "user", "content": "Hi again, friend"}],
            ),
        ),
    ]
)

print(message_batch)
```

*What to inspect.* The returned object should have `"type": "message_batch"` and an `id` in the style of `msgbatch_01HkcTjaV5uDC8jWR4ZsDV8d`. It also carries `created_at` and `expires_at` timestamps. The sample batch with that `id` was created at `2024-09-24T18:37:24.100435Z` and expires at `2024-09-25T18:37:24.100435Z`, one day afterward.

*What a pass does not prove.* Getting a batch object back says nothing about whether each `params` object is valid. The API checks `params` asynchronously and reports validation errors when the entire batch has finished processing, so a malformed request surfaces late.

*Added step.* Before the helper builds a large batch, take one representative set of parameters and send it to the Messages API directly. That call verifies the request shape, and the plan treats it as a prerequisite for the batch test.